**Q: I run a small shop and have just one tool hooked up. Honestly, some weeks all I've got is a spreadsheet. Can I still use the report-pack skill, and what would I even say to get it going?**

Yes. The report-pack skill in Anthropic's Small Business plugin runs on any single connected data source, or entirely from an uploaded CSV or XLSX file. It is meant to be used when an owner asks for their report pack or their weekly or monthly numbers. The example phrases it lists are "send me the usual report," "run my report pack," "set this up to come every Monday," and "I want these numbers on a schedule."